**Unified Claude in Claude Desktop**

Unified Claude is the form of Claude Desktop that combines chat and Claude Cowork behind a single message box. A person who opens the app types a request straight away, without first choosing between chat and Cowork.

Anthropic's Claude changelog announced that unified Claude had become generally available and was on by default in current versions of Claude Desktop. The announcement covers organizations that reach Claude through one of three third-party clouds: Amazon Bedrock, Google Cloud, or Microsoft Foundry.

Since the user no longer picks a mode, the device decides what a message becomes. Where the device can run Cowork, sending a message starts a Cowork session, and that session follows the user's Cowork settings. Where the device cannot run Cowork, the same message starts a chat. Two colleagues in one organization can therefore type identical text into Claude Desktop and get different kinds of session, one Cowork and one chat, because only one of their devices can run Cowork.

Work done before the change remains reachable. Earlier chats stay in the sidebar once unified Claude is on, and so do earlier Cowork tasks. The single message box changes how new work begins, while the sidebar continues to hold both kinds of past work.